At a regional gym chain, Tomás is the entire marketing department. He writes the copy, plans the promotions, watches rival gyms, and reports results to the owner, with a separate pile of notes for each job.

The Marketing plugin for Claude Cowork covers that range. It helps create content, plan campaigns, and analyze performance across marketing channels. It also helps maintain brand voice consistency, track competitors, and report on what's working. The plugin ships with skills that Tomás can run as starting points, including /performance-report and /campaign-plan.

In organizations where an admin manages plugins, the Marketing plugin may not be available yet. Tomás could skip it in that case: a plain prompt asking Cowork to analyze the campaign's ad performance, build the recap deck, post a Slack digest, and create a shared artifact works without the plugin.